**Enhanced clarity in the April 15, 2024 Consumer Terms of Service**

"Enhanced clarity" was the label Anthropic gave to the first key change in its Consumer Terms of Service update effective April 15, 2024. Under that heading, Anthropic reported that it had reorganized its Terms of Service and simplified them, with the goal of making them easier to understand. Anthropic also said that it had some help from Claude in doing this work.